**Reading `not fetched with a custom ANTHROPIC_BASE_URL`**

The message `not fetched with a custom ANTHROPIC_BASE_URL` appears in Claude Code sessions that are pointed at an LLM gateway through the `ANTHROPIC_BASE_URL` variable. Turning off dynamic workflows on the claude.ai admin settings page for Claude Code doesn't stop them in such a session. To see the message, run `/status` and read the value on the line labeled `Organization policy`.